**How to carry out the risk assessment in Task 1 of initiating-coverage**

Step 6 of Task 1 (Company Research) in the initiating-coverage skill, part of the equity-research plugin in Anthropic's financial-services repository, is the Risk Assessment. It tells Claude to identify 8-12 distinct risks, to cover all four categories, and to write 50-100 words on each risk.

1. Begin with company-specific risks, for which the skill lists 4-6. The listed items are execution risk (can management deliver?), customer concentration, key person dependency, product or technology obsolescence, geographic concentration, and integration risk, which applies if there has been recent M&A (merger and acquisition activity).
2. Add 3-4 industry or market risks. The skill names competitive intensity, regulatory changes, technology disruption and market saturation.
3. Cover 2-3 financial risks. The list holds the profitability timeline, funding requirements, debt levels and covenants, and the cash burn rate if the company is unprofitable.
4. Finish with 2-3 macroeconomic risks. These are economic sensitivity (cyclical vs. defensive), interest rate sensitivity, foreign exchange exposure and geopolitical factors.
5. Write every entry the same way. Describe the risk clearly, quantify its impact if possible, note its likelihood and severity, and identify the factors that mitigate it.

Anthropic's repository states that its agents draft analyst work product for review by a qualified professional and do not make investment recommendations.